**I figured I'd put `"stream": true` in my POST to watch a Managed Agents session work in real time. Is that how it's done over raw HTTP?**

Streaming in Claude Managed Agents has its own URL. Take the session's events path, add `/stream`, and open it with `curl -N`. The session's events come back as server-sent events (SSE), a text format of `event:` and `data:` lines.

```bash
HEADERS=(
  -H "Content-Type: application/json"
  -H "x-api-key: $ANTHROPIC_API_KEY"
  -H "anthropic-version: 2026-10-21"
  -H "anthropic-beta: managed-agents-2026-04-01"
)

curl -N https://api.anthropic.com/v1/sessions/$SESSION_ID/events/stream \
  "${HEADERS[@]}"
```

Those four are the common headers for Managed Agents calls, and the last one is the beta header. Messages to the agent are posted separately, to `/v1/sessions/$SESSION_ID/events` without the `/stream` suffix.